**Will using your own key affect speed?**

Before a code-review tool moves its Claude Platform stored data under a key the team holds, the lead developer wants to know whether timing targets need any slack. Her guess is that the key is fetched once and costs nothing afterward.

Customer-managed encryption keys (CMEK) work differently, because the key never leaves the key management service (KMS) and Anthropic keeps no copy. Anthropic encrypts stored data with data keys and asks the KMS to wrap (encrypt) or unwrap them. Each wrap or unwrap is a round trip to the KMS, which can add a little latency to reading and writing stored data.

Key location is something she can choose. On Claude Platform and Claude Enterprise, Anthropic processes all encryption operations in US regions, and a key outside the US costs some latency. Each KMS setup page names the lowest-latency regions.